Unless a gap is named, data that was never pulled cannot be told apart from data that contained no complaints. To prevent that confusion, the review-reputation skill in Anthropic's Small Business plugin has Claude close each run with an honest Sources block of counts and named failures. Every line identifies the connector really read, so a PayPal and HubSpot shop lists those tools while a Stripe and Zoho Desk shop lists its own. The skill says the note after the dash matters as much as the numbers.